**Our Claude app's eval runs cleanly, yet the product lead never looks at the score when we decide on deploys. What went wrong?**

Check whether that person ever saw the test inputs. An eval is a set of input examples, a way to run the app on them, and a way to grade each output. The owner trusts the final number because they looked at those inputs and approved them. When that approval is skipped, you get the situation you describe: an eval that is technically runnable and practically ignored. Put the actual cases in front of the lead, ask whether they represent what the app sees, and hold further work on the eval until the lead has looked and said yes.